**Experienced dev, two questions on skipped progress updates in the sample Python async tool loop: what happens next, and when do I decide?**

Context for others: in this Claude Messages API loop, `add_results` builds the message of tool results and `add_response` stores Claude's response. When `add_results` skips a progress update (new output from a still-running call), keep that output and send no request.

Make the decision only after `add_response`. The loop tracks unanswered results here:

```python
last_results: dict[str, ToolResultBlockParam] = {}  # by tool_use id: the results in the last message while no response from Claude follows it
```

During a hold, when the loop leaves Claude's `wait` call unanswered while work runs, the response isn't stored yet. `last_results` therefore still has the results from before that response, and an earlier decision would read those.